**Q: I've opened `memory.py` in Anthropic's Agent SDK workshop and I'm new to this. What am I looking at?**

The Python file holds the two halves of the guided demo's memory feature for the Claude Agent SDK. The tool half, which lets the agent save memories, follows the same pattern as the demo's research tools: functions marked with the `@tool` decorator, served through an MCP (Model Context Protocol) server.

The hook half has a different shape. It is an async function with a specific signature, wrapped in `HookMatcher`. The SDK runs it on the `UserPromptSubmit` event to inject saved memories. The demo wires the two halves in separately:

```python
mcp_servers["memory"] = make_memory_server()   # tool half
hooks = {"UserPromptSubmit": [memory_hook]}    # hook half
```